**Q: While a tool call is waiting on approval in Claude Managed Agents, can the user keep chatting? I'd like them to ask follow-ups before they decide.**

That depends on whether async tools are in use. Without async tools, a call that is paused for confirmation blocks new messages to the session, so those follow-ups won't go through while it is pending.

A call is in this state when its tool-use event has `evaluated_permission` set to `ask` and your client has not yet sent `user.tool_confirmation`. Waiting it out doesn't help, because a paused call stays paused indefinitely. For a conversational app driven by `user.message` events, put the approval decision in front of the user as soon as the tool-use event arrives, send the confirmation, and then carry on with the conversation.